Accept edits mode (`acceptEdits`) in most Claude Code cloud sessions lets Claude run most shell commands and make most file edits without asking. That reach is wider than on your own computer, where the mode auto-approves reads, file edits, and common filesystem commands such as `mkdir`, `mv`, and `cp`. Cloud sessions honor `defaultMode: "acceptEdits"` from settings, so the mode can be set as a default there.